**Tying your application's Claude API access to one workspace**

Single-workspace scope is what both recommended authentication methods have in common for an application that calls the Claude API to run Claude Managed Agents, currently in beta. An API key limited to a single workspace meets the recommendation, but it is the second choice, meant for cases where federation isn't possible. The first choice, whenever it is available to you, is a Workload Identity Federation rule that is enabled in just one workspace.